A solo developer tuning a Claude-based gardening calendar needs a dollar figure per eval run for the round's status table, but the full report viewer isn't present on her machine. In the Claude API skill's hill-climbing workflow (`/claude-api hillclimb`), the runner writes `results.jsonl`, one row per case per repeated run, without computing cost. When the full viewer is on disk, it derives `cost_usd` for each row. Otherwise `cost_usd` is worked out per row at reporting time: take the row's `model` and `usage`, apply that model's current prices, and price cache writes at 1.25× the input rate. The price of a cache read differs by model, so it is looked up for the model in the row. A row with `judge_model` and `judge_usage` adds that cost too. These figures feed the status table's `$/run` and `spend`.